# Decision guide: missing directories and Claude Code background sessions

A Claude Code background session, started with `/background` or `claude --bg`, needs a working directory that exists. Two different messages report a missing one, and your version determines which you get.

**Was the directory removed while the session was starting?** Claude Code doesn't start the session, and it names the directory:

```text
Couldn't start a background session (working directory no longer exists or is not accessible: /tmp/demo)
```

**Was the directory already gone before you started?** From v2.1.281, the message is `<path> could not be resolved on disk`. It is a variant of the `Workspace not trusted` error, but the cause it names is different: Claude Code couldn't find the session's directory on disk.

| Situation | Version | What you see |
| :- | :- | :- |
| Removed during startup | Before v2.1.257 | The session appeared to start, then showed in agent view as a failed row with the same reason |
| Removed during startup | v2.1.257 or later | `working directory no longer exists or is not accessible` |
| Already gone | Before v2.1.281 | The "working directory no longer exists" message also covered this case |
| Already gone | v2.1.281 or later | `could not be resolved on disk` |

**Choosing a fix.** Both messages leave you two options:

- If the work belongs at that path, recreate the directory the message names and try again.
- If the path doesn't matter, use a directory that exists. Dispatch from it after the "working directory no longer exists" error, or start a new session from it after `could not be resolved on disk`.